# Design Note: From First Chat to a Workflow You Can Hand Off

This note describes how the Claude Academy course AI Fluency for Scientists (beta) moves a learner from planning to delegation.

**Planning comes first.** The course's advice is that a scientist should work out a plan for collaborating with an AI before giving it any work. Part of that plan is a set of rules about which data the scientist feels comfortable sharing. A related course goal is learning to get help with analyzing sensitive data without sharing that data.

**Context comes next.** The course holds that an AI without context about the user's work tends to give generic answers. Learners therefore give the AI their research, their methods and their goals, and they learn to make this context persist from one session to the next.

**Answers should be checkable.** Another course goal is asking for answers that show their code, assumptions and sources, so the scientist can check them.

**Chat has a limit.** In a chat, the user directs every step. The AI consequently saves time only while the user is there. The section *Learn to work agentically* responds by teaching how to hand over a whole workflow rather than steering each step.

**Delegation is paired with testing.** The course teaches handing off a workflow together with testing whether its result can be trusted. By the end of the agentic section, the learner has two things: a tested skill that does part of their work the way they would, and an agent that reports on their field every week.